"Building Effective Human-Agent Teams" is the course that Claude Academy's "Introduction to Claude Tag" course recommends as a next resource for your team lead. The recommendations are sorted by role: some are for anyone, some are for whoever sets Claude Tag up for the channels, and this course is the entry listed for the person who leads the team.